The two voices in a conversation deserve different weight in a summary. What the user said, asked for, or established should remain near the original wording. The model's own reasoning can be cut down to its conclusions and outputs, provided nothing required is dropped. A longer summary is acceptable if that keeps six things complete: problems, options, decisions and constraints, status, open items, and exact details. The goal is a fresh context window that resumes with no repeated work. Anthropic's summarization instruction for client-side compaction with Claude Fable 5.1 sets these priorities.